**Q: How many references should I expect in a protocol drafted with the clinical-trial-protocol skill, and where do they come from?**

Expect 30-60. Step 4 of the clinical-trial-protocol skill in Anthropic's anthropics/healthcare repository directs Claude to write Section 11, References, at a length of 60-150 lines. The citations are grouped by category, and Claude is told to draw them from the Step 1 research data, meaning the research done earlier in the skill's workflow. Step 4 lists `waypoints/01_clinical_research_summary.json` among its required files. Keep in mind the skill's README disclaimer that generated protocols are preliminary and do not constitute official FDA or IRB determination or approval.